# Troubleshooting: MCP discovery responses behind a shared gateway

**Applies to:** Model Context Protocol (MCP) version 2026-07-28, where a gateway or caching proxy stores the `DiscoverResult` that a server returns for `server/discover`.

## Symptom: a client with a new access token receives a response cached for another token

Inspect `cacheScope` in the stored result. This field declares the intended scope of the cached response and is the MCP counterpart of HTTP `Cache-Control: public` versus `Cache-Control: private`.

- If it reads `"private"`, the gateway is at fault. Reuse is allowed only inside the authorization context that obtained the response, and caches MUST NOT be shared between contexts. Keep a separate cache for each access token.
- If it reads `"public"`, the gateway is within the rules. The server has declared that the response holds no user-specific data, so any client or intermediary MAY cache it and serve it across authorization contexts. Should the response in fact vary by user, the value is wrong and the server needs to send `"private"`.

## Symptom: the server sees `server/discover` every time the result is needed

Look at `ttlMs`, the server's caching hint in milliseconds:

```json
{
  "resultType": "complete",
  "supportedVersions": ["2026-07-28"],
  "capabilities": { "tools": {} },
  "ttlMs": 0,
  "cacheScope": "public"
}
```

With `ttlMs` at 0, repeated calls are permitted behavior. The response SHOULD be regarded as stale on arrival, and the client MAY fetch it again whenever it needs the result. To reduce the traffic, have the server send a positive value. The client SHOULD then consider the result fresh for that number of milliseconds after the response arrives.